**The `.env` file in the Rust MCP client**

`.env` is optional for the Rust client from the Model Context Protocol (MCP) "Build an MCP client" tutorial. When the file is missing, the client reads `ANTHROPIC_API_KEY` from the environment. An unset or empty key makes the client connect, print the server's tools, and exit with instructions for setting the key. To fix that, export the key, or create a `.env` in the directory where the client runs with this content:

```text
ANTHROPIC_API_KEY=your-api-key-goes-here
```